By default, a Claude Managed Agents agent with subagents enabled may define its own unsaved agents, known as inline agents, as it spawns session threads. A developer who wants threads to run only saved agents can turn that ability off, provided that at least one agent is named in the subagents `predefined_agents` list. The switch is the optional `inline_agents` field of `BetaManagedAgentsMultiagentSubagentsEnabledParams`, whose type is `BetaManagedAgentsMultiagentInlineAgentsParams` or null.